An operations director at a packaging company receives a memo that names a specific patent near a new sealing process. His instinct is to file it away and keep the schedule.

The `fto-triage` skill in the ip-legal plugin of Anthropic's claude-for-legal repository warns against that. Whatever else the triage finds, it tells Claude always to flag willfulness risk. Once the triage surfaces a specific patent, the company has knowledge of it. Proceeding with the product without further counsel review after that point can support a willfulness finding and enhanced damages under § 284.

The memo carries this warning in its Willfulness note. That note says patent counsel should document the path forward. It also says that the business decision to launch, design around or license is informed by a formal freedom-to-operate opinion and counsel's judgment, not by the triage.